# How to let a Claude Code mod's skipped hooks run

This procedure is for administrators who deploy managed settings. It applies when the built-in guard, a policy mod named `sec-default@builtin`, is passing over hooks that a user's mod (a plugin that runs code inside Claude Code) registered.

1. **Find the affected hooks.** On Claude Code v2.1.299 or later, open `/plugin` on the user's machine. A note in the plugin's details and in the **Errors** tab lists the skipped hooks as the mod registered them. Some skips produce no note, for example `tool.describe` on the descriptions of your organization's tools.

2. **Pick one of two changes to managed settings.**

   *Run the mod as your organization's.* Install it so that it counts as yours. Its hooks on those events then run, and every other mod remains under the guard. The mod turns on for everyone who receives these settings. If you add it to `prependPlugins`, keep `sec-default@builtin` in that list.

   *Remove the guard.* Omit `sec-default@builtin` from `prependPlugins`. An empty list does it:

   ```json
   {
     "prependPlugins": []
   }
   ```

   The effect is wider than the events you wanted. The entire guard is gone, a user's mod can do what the guard otherwise stops, and the guard's options stop applying.

3. **Allow for the delivery method.** When a list without the guard arrives through server-managed settings, Claude Code keeps the guard loaded until the server confirms the settings for the session.

4. **Verify.** On a machine running v2.1.299 or later, open `/plugin` in a session and check that the note is gone. The same check works for either change.